To catch smaller sponsor logos in 1920x1080 broadcast frames, an ad-monitoring service switched to a Claude model on the high-resolution tier. Every box now sits too far right and too low, and no request fails.

A resolution tier sets two image limits, an edge length and a token count, and the rescaling code must use those of the model that was called. With the standard-tier defaults, `max_edge=1568` and `max_tokens=1568`, the code assumes the frame became 1456x819. It actually fits within the high-resolution tier unchanged, so each coordinate is divided by the wrong size and shifts silently. Pass `max_edge=2576` and `max_tokens=4784` to the Python helper, or to any helper built on it:

```python
import math

def resized_size(width, height, max_edge=1568, max_tokens=1568):
    def fits(w, h):
        return (
            math.ceil(w / 28) * 28 <= max_edge
            and math.ceil(h / 28) * 28 <= max_edge
            and math.ceil(w / 28) * math.ceil(h / 28) <= max_tokens
        )

    if fits(width, height):
        return (width, height)
    if height > width:
        resized_h, resized_w = resized_size(height, width, max_edge, max_tokens)
        return (resized_w, resized_h)
    aspect_ratio = width / height
    lo, hi = 1, width
    while lo + 1 < hi:
        mid = (lo + hi) // 2
        if fits(mid, max(round(mid / aspect_ratio), 1)):
            lo = mid
        else:
            hi = mid
    return (lo, max(round(lo / aspect_ratio), 1))

print(resized_size(1920, 1080, max_edge=2576, max_tokens=4784))  # (1920, 1080)
```